Crossword fans using a clue-hint app suddenly see an error screen on every hint request. The app's developer had just switched to Claude Opus 5.6 on the Claude API. The logs show a 400 error, and each failing request ends with an assistant message reading "Hint:", left there for Claude to finish.

That trailing fragment is a prefill: a partial assistant response supplied for Claude to continue. Claude 4.6 and later models, along with Claude Mythos Preview, reject any request whose last assistant turn is prefilled, and the 400 error is the result.

The fix is narrow. The developer deletes the final "Hint:" message so that the request ends with the player's `user` message. The earlier hints that the app replays as conversation history can stay, because assistant messages at other points in the conversation are not affected.